Having cleaned up his customer list, a landscaping contractor wonders whether he can also look at an invoice in GoHighLevel from the same Claude chat. None of the contact-focused skills he has been using seems to match that request.

The Contact Manager for GoHighLevel plugin by MakeBox AI includes a skill for such cases, named `more-gohighlevel-tools`. It reads or changes any part of GoHighLevel other than contacts, and it shows everything MakeBox can do there. Its description says to use it when no other installed skill fits. An invoice is outside contacts, and invoices are among the areas MakeBox AI lists for its more than 700 actions, so the request belongs to this skill. The contractor can also ask to see the full range of what MakeBox offers in GoHighLevel.